**Server-managed settings depend on the Claude Code client**

Server-managed settings, the central Claude Code configuration for Claude for Teams and Claude for Enterprise organizations, rely on the client to fetch and apply them. Two kinds of client escape them. A modified Claude Code binary lets the user who runs it bypass any client-side control, this one included. An older Claude Code version that predates the feature neither fetches nor applies the settings.